Messy spreadsheet data can be cleaned at the level of a range, an active sheet, or an entire file with a ready-made workflow from Anthropic. Related workflows run comparable company analyses, audit a model for formula errors and balance-sheet integrity, and build and populate templates for leveraged buyout (LBO), discounted cash flow (DCF), and 3-statement models. Anthropic shipped these four kinds of financial analysis workflow preloaded as the starter skills of Claude for Excel.